# Troubleshooting: Skills and Settings in the Python Agent SDK

These entries cover the `skills` and `setting_sources` fields of `ClaudeAgentOptions`. The `skills` field limits the main agent's skills, and `setting_sources` controls which filesystem settings load.

**Local settings stopped applying after I added `skills`.**
The default for `setting_sources` is `None`, which normally loads all sources. Setting `skills` changes what that default means: with `setting_sources` unset, only the user and project sources load. Set `setting_sources` explicitly to keep local settings.

**A `ValueError` is raised before Claude Code starts.**
Check the names in `skills`. The option accepts the string `"all"`, which enables every discovered skill, or a list of exact skill names. From Python Agent SDK 0.2.129, malformed names and wildcard-form names are rejected with a `ValueError` before the Claude Code process starts. Replace a pattern with the full names, or pass `"all"`.

**I pass both `tools` and `skills`.**
Include `"Skill"` in the `tools` list:

```python
from claude_agent_sdk import ClaudeAgentOptions

options = ClaudeAgentOptions(
    tools=["Bash", "Skill"],
    skills=["release-notes"],
)
```

Here `release-notes` stands for the exact name of one of your own skills.

**Policy still applies although I passed `setting_sources=[]`.**
An empty list disables user, project, and local settings, but it doesn't switch off managed configuration. Endpoint-managed policy loads regardless of the option. Server-managed settings are fetched when the session authenticates with an organization credential on an eligible configuration.